The integration-management skill in Anthropic's claude-for-legal repository (corporate-legal plugin) lists seven standard Day 1 items tagged legal-owns, meaning legal is responsible for them. Four are critical: the entity name change filing if the acquired entity is being renamed, bank account signatory updates, execution of any IP assignments deferred from closing, and confirming the D&O tail policy is bound for the acquired entity's directors. Three are high priority: registered agent notification of the ownership change, domain name and social media account transfer, and Secretary of State ownership notifications where state law requires them.